**Q: I have a plugin that syncs from claude.ai, but my terminal reports it as not loaded. How do I use that copy?**

A plugin synced from claude.ai has the lowest precedence in a Claude Code terminal session. If any enabled plugin from another origin has the same manifest name, such as a marketplace install, a `--plugin-dir` plugin, or a skills-directory plugin, Claude Code loads that one and reports the synced copy as not loaded. To use the claude.ai copy, disable your own copy of the plugin. If you disable it outside the `/plugin` panel, run `/reload-plugins` or start a new session afterward.